Priya, a marketing analyst, has had a Slack thread going with Claude since the morning. At lunch her admin connected the team's analytics service, so she returned to the same thread and asked for last week's numbers. Claude answered, "I can't reach…", and she went back to pasting figures in by hand.

The timing explains it. In Claude Tag, which answers `@Claude` mentions in Slack, an existing thread isn't told about a connector (a connected service) that was added after the thread started. The connector does still work in that thread.

Priya has two options. She can stay in the thread and name the analytics service in her request, asking Claude to use it. Or she can start a fresh thread and ask there. If neither helps, an admin should confirm that the connector applies to her channel.